**Q: Our MCP server wants DPoP-bound tokens rather than plain bearer tokens. How do I do that from the Inspector CLI, and why does it refuse when I add `--use-stored-auth`?**

Pass `--dpop`, which sender-constrains the server's tokens with DPoP (RFC 9449) for that run. For an ad-hoc `--server-url`, this flag is the only way to turn DPoP on in the MCP Inspector CLI. A catalog entry's `oauth.dpop` setting applies on its own, with no flag needed.

The refusal is by design: `--use-stored-auth` injects a plain bearer token, so the CLI won't combine it with `--dpop`. To present a stored token with proofs, use `--stored-auth-only --dpop`:

```bash
mcp-inspector --cli --server-url https://api.example.com/mcp --transport http \
  --stored-auth-only --dpop --method tools/list
```